Starting a workflow run is the agent's decision in Claude Managed Agents (beta). After dynamic workflows are enabled with the `multiagent_20261001` type (not offered on Amazon Bedrock), the agent determines whether and when to launch a run, meaning a background program of many agents. You can steer it through the system prompt or a `user.message`. No approval step precedes the launch, so an instruction such as "Before you start a run, describe its phases and how many agents each one runs. Then wait for my go-ahead" is a request that nothing enforces.